The `tools` array of a Claude Messages API request can hold both `web_search` and `web_fetch`, which lets one request search the web and read full pages. This Python SDK example gives each tool its own `max_uses` value, 3 for search and 5 for fetch, and enables citations on the fetch tool:

```python
client = anthropic.Anthropic()

response = client.messages.create(
    model="claude-opus-5-6",
    max_tokens=4096,
    messages=[
        {
            "role": "user",
            "content": "Find recent articles about quantum computing and analyze the most relevant one in detail",
        }
    ],
    tools=[
        {"type": "web_search_20250305", "name": "web_search", "max_uses": 3},
        {
            "type": "web_fetch_20250910",
            "name": "web_fetch",
            "max_uses": 5,
            "citations": {"enabled": True},
        },
    ],
)
print(response)
```